**Applying an edit to the Claude Desktop configuration from a terminal**

Changing the Claude Desktop configuration from the command line takes three steps: strip the fields a write refuses from the downloaded `desktop-config.json`, edit the result, and post it.

```bash
jq -e 'select(.version != null) | {config, status, group_settings, expected_version: .version}' \
  desktop-config.json > update.json
# Edit update.json, then:
curl -sS --fail-with-body -X POST https://api.anthropic.com/v1/organizations/desktop_config \
  -H "x-api-key: $ANTHROPIC_ADMIN_KEY" \
  -H "anthropic-version: 2023-06-01" \
  -H "content-type: application/json" \
  -d @update.json
```

Only `config`, `status`, `group_settings` and `expected_version` survive the filter. The POST goes to the Admin API's `desktop_config` endpoint with the key from `ANTHROPIC_ADMIN_KEY`.